**Code review: a Java tool whose result was meant to be cached**

*Pull request summary:* add a manual-search tool to a Java service that calls `claude-opus-5-6` through the Java SDK's tool runner (beta). The tool runner executes tools when Claude calls them and sends the results back. The first draft built its return value with `ofString()`, and the author asked where `cache_control`, the prompt caching marker, should go.

**Comment 1, on the return value.** The Java runner does not currently let you set `cache_control` on the outer `tool_result` block. Switch the `BetaToolResultBlockParam.Content` from `ofString()` to `ofBlocks()` and put `cacheControl` on the inner text block.

**Comment 2, on the input class.** Keep the annotations. The class carries `@JsonClassDescription`, each field carries `@JsonPropertyDescription`, and `BetaRunnableTool.of` pairs the class with the function that does the work.

Revised code:

```java
@JsonClassDescription("Search product manuals")
static class SearchManuals {
    @JsonPropertyDescription("Search query")
    public String query;
}

BetaRunnableTool searchManuals = BetaRunnableTool.of(SearchManuals.class, input -> {
    String largeResult = "..."; // long manual text
    return BetaToolResultBlockParam.Content.ofBlocks(List.of(
        BetaToolResultBlockParam.Content.Block.ofText(
            BetaTextBlockParam.builder()
                .text(largeResult)
                .cacheControl(BetaCacheControlEphemeral.builder().build())
                .build())));
});

void main() {
    AnthropicClient client = AnthropicOkHttpClient.fromEnv();

    BetaToolRunner runner = client.beta()
        .messages()
        .toolRunner(MessageCreateParams.builder()
            .model(Model.CLAUDE_OPUS_5_6)
            .maxTokens(1024)
            .addUserMessage("How do I reset the printer?")
            .addTool(searchManuals)
            .build());

    for (BetaMessage message : runner) {
        IO.println(message);
    }
}
```

**Comment 3, on the nesting.** Reading outward, the builder makes a `BetaTextBlockParam` that holds the text and a `BetaCacheControlEphemeral`. `Block.ofText` wraps it, `List.of` collects it, and `ofBlocks` turns the list into the content.

**Comment 4, on the loop.** Nothing changes here. The tool goes in through `.addTool(...)` on the `MessageCreateParams`, and the `BetaToolRunner` is iterated one `BetaMessage` at a time. Approved with these edits.